Sessions in Claude Managed Agents (beta) don't pick up a type change made to their agent afterward. Updating an agent from `coordinator` to `multiagent_20261001` leaves every existing session as it was. The new `multiagent` block, with its settings for subagents, workflows and the advisor, applies to sessions that you create after the update. The `multiagent_20261001` type isn't available on Amazon Bedrock.